Lucía has been woken at 3 a.m. too often for problems that could have waited. As she helps her healthcare-scheduling team set up an AI incident assistant, she asks where urgency gets decided and who hooks the assistant up to their monitoring.

Anthropic's On-Call Kit has two urgency tiers. A page wakes a human now; a morning log line waits for the daily summary. The file `ONCALL.md` decides which is which, so that is where Lucía should look when a signal lands in the wrong tier.

Access to tools runs through MCP, the connector protocol Claude uses to reach things like the metrics source or the pager. The team's Claude org Owner attaches these connections, as described in `TAG-SETUP.md`, so that is the person Lucía needs to involve.